Portfolio Review, the fourth numbered part of the `/pre-meeting` prep document in Anthropic's Claude for Financial Advisors plugin, relies on the advisor's investment systems. According to the plugin's fictional Miller demo, on a real client performance, drift and flows are pulled from the portfolio platform, which may be Orion Connect, Addepar or Envestnet/Tamarac. The demo adds that holdings, balances and flows can also come from the custodian, Schwab.